**Which fields move with the project activity fix?**

*Claude Enterprise Analytics API. Need to know what to exclude from anomaly alerts.*

The fix, scheduled for November 24, 2026, was to count most project chat messages that had been left out, such as those sent after a chat moves into a Cowork cloud session (a sandbox where Claude runs code).

In Get Chat Project Usage, `message_count`, `distinct_conversation_count`, and `distinct_user_count` could rise, and more projects could appear.

In List User Activity filtered by `project_id`, `message_count` and `distinct_conversation_count` could rise, `last_activity_date` could be later, and more users could appear.

The change was to apply to data for November 20, 2026 (UTC) and later, including days you had already pulled. Earlier days were not to be recounted.